**Q: I'm new to LlamaIndex. I've wrapped my PDF indexes as tools and built an agent with Claude. How do I actually ask it something?**

Pass your question as an ordinary string to `agent.chat()`. The Claude Cookbook's LlamaIndex ReAct agent tutorial (Python, published March 2, 2024) does this with a ReAct agent, one that alternates between reasoning and calling tools. Its tools are QueryEngine (RAG) tools over the 2021 Uber and Lyft 10-K filings, held in a list called `query_engine_tools`.

```python
from llama_index.core.agent import ReActAgent
from llama_index.llms.anthropic import Anthropic

llm = Anthropic(model="claude-opus-5-5")

agent = ReActAgent.from_tools(
    query_engine_tools,
    llm=llm,
    verbose=True,
)

response = agent.chat("What was Lyft's revenue growth in 2021?")
```

That question is plain language and names no tool. The model behind the agent is Claude Opus 5.5.